Setting `sandbox.idleTimeout` to `30m` brings back the idle period that self-hosted Claude Managed Agents used by default on Kubernetes in 0.15.0 and earlier. Later releases end an idle sandbox, along with its processes, after about 5 minutes. Make the change if your agents leave processes running, and make it in every sandbox values file (such as `cma-values.yaml`):

```yaml
sandbox:
  idleTimeout: 30m
```